# Retry or fix? An error policy for a ZDR marking job

A batch job that marks end customers as eligible for zero data retention (ZDR) updates each Claude user profile through `POST /v1/user_profiles/{id}`. In the Python SDK, the beta call looks like this (substitute your own IDs):

```python
client = anthropic.Anthropic()

profile = client.beta.user_profiles.update(
    "uprof_011CZkZCu8hGbp5mYRQgUmz9",
    policy_attestations={
        "efs_edc_20261119": {
            "type": "list",
            "eligibility_list_id": "elst_011CZkZEw1jJdr7oATSiWoB2",
        },
    },
    betas=["platform-efs-attestation-2026-11-05"],
)
```

The `elst_` ID identifies the eligibility list version that produced the match. End customers who qualify under criteria Anthropic approved in writing get `{"type": "policy"}` instead. Either way, the profile's other `policy_attestations` keys survive the update.

**Retry on `503`.** Anthropic couldn't check your access, so send the request again.

**Investigate on `400`.** There are four causes:

1. The beta header is absent. You pass `platform-efs-attestation-2026-11-05` yourself in the SDK and CLI, and you must not send any beta whose name begins with `user-profiles-`.
2. The `elst_` ID was never published or has been retired. For a retired version, rematch the end customer against the newest list and use that ID.
3. Your organization has no access to the list.
4. You sent the `policy` value, but your organization is required to name a list version.

**Investigate on `403`.** There are two causes:

1. The credential lacks the developer role or higher.
2. The organization isn't able to mark end customers. Confirm that the Platform Zero Data Retention terms were accepted and that the credential belongs to the organization serving your end customers.